Groups endpoints under Zoom User list their granular OAuth scopes in two variants, one ending in `:admin` and one ending in `:master`, and never in an unsuffixed form. That pattern is recorded in the scopes reference of the partner-built Zoom plugin for Claude in anthropics/knowledge-work-plugins. A single endpoint departs from it: "Add group admins" lists only `group:write:administrator:admin` and has no `:master` entry.